A separate organization with HIPAA readiness enabled is the right destination for workloads that carry protected health information (PHI) on Claude Platform on AWS. Turning on HIPAA readiness depends on a Business Associate Agreement (BAA) with Anthropic. One kind of workspace must never receive PHI, because its feature is neither HIPAA-eligible nor within the BAA's coverage: a workspace using the Enterprise Frontier Safeguards (EFS) beta. The same BAA also makes EFS unavailable on two other platforms.